# Troubleshooting: Claude API Spans From a Workspace Are Not Arriving

**Symptom.** An OpenTelemetry collector is registered as a Claude API telemetry destination, but spans from one workspace do not show up there.

**Background.** A telemetry destination is an OTLP/HTTP endpoint owned by an organization. The routing rule has two conditions: a workspace's spans are sent to each destination that is enabled and that covers the workspace. Retrieve the destination with `GET /v1/organizations/telemetry_destinations/{destination_id}` and work through the response.

**Check 1: Is the destination enabled?** Look at `state`. It is an object, and an enabled destination shows `{"type": "enabled"}`. The API can disable a destination, so confirm the current value instead of assuming it.

**Check 2: Does it cover the workspace?** The `workspaces` field is also an object, for example `{"type": "all"}`. Confirm that the coverage includes the workspace whose spans are missing.

**Check 3: What do the trace settings say?** The top-level `traces` object holds four fields: the boolean `enabled`, an `endpoint_url`, `content_mode` (one value is `"metadata_only"`), and `max_content_bytes`. Compare the `endpoint_url` with the collector's address.

**Check 4: Are the expected headers listed?** A destination's request headers are sent with every delivery. The response includes `header_names`, an array of strings, to compare with what the collector expects.

**Check 5: What happened on recent deliveries?** Open `delivery_health.traces` and read `last_error`, `last_error_at`, and `last_success_at`.

The key `traces` appears twice in the response. At the top level it holds settings, and under `delivery_health` it holds the latest delivery results.